A developer who uses prompt caching on the Claude API and tracks context window consumption from one input number alone will undercount. Caching divides the input total reported in the response's `usage` field into three parts, and cached tokens still take up room in the window. The full input figure is the sum of `cache_creation_input_tokens`, `cache_read_input_tokens`, and `input_tokens`.

```
full input = cache_creation_input_tokens + cache_read_input_tokens + input_tokens
```